**Briefing: Who Controls the State of a Claude API Telemetry Destination**

In the Claude API's beta Telemetry Destinations endpoints, an OpenTelemetry destination registered by an organization has a state that determines whether it receives deliveries. `BetaTelemetryDestinationState` has two forms, enabled and disabled.

**Two parties change the state.** A caller can set a destination to either state. The API also acts by itself in some cases and disables a destination that was enabled.

**The reason identifies which party acted.** A disabled state has a `reason`, typed as `BetaTelemetryDestinationDisabledReason`, with four possibilities:

- `caller` means that a caller disabled the destination.
- `sustained_failure`, `invalid_address` and `redirect` each mean that the API disabled it automatically, and each names why.

**Only the API writes the reason.** A caller expresses the desired state through `BetaTelemetryDestinationStateParams`, which sets it by `type` alone. The caller cannot set the `reason` of a disabled state.

**An automatic disable is never permanent.** Whichever automatic reason applies, an update that sets `state` to `enabled` reverses it. The update goes to this endpoint:

```
POST /v1/organizations/telemetry_destinations/{destination_id}
```

**Disabling twice preserves the first reason.** If a destination is already disabled and an update sets `disabled` again, the destination keeps its reason. For instance, a destination that the API disabled with `redirect` still reports `redirect` after a caller sends such an update, and one that a caller disabled still reports `caller`.